The `tunnel-setup` Secret holds the setup token on a Helm install of a Claude Enterprise MCP tunnel. When replacing a setup-created certificate authority, recreate it by deleting any existing copy and pasting the token at a silent prompt:

```bash
kubectl -n mcp-tunnel delete secret tunnel-setup --ignore-not-found
(
  printf 'Setup token: '; read -rs TOKEN; echo
  [ -n "$TOKEN" ] && printf %s "$TOKEN" |
    kubectl -n mcp-tunnel create secret generic tunnel-setup \
      --from-file=setup-token=/dev/stdin
)
```

Success prints `secret/tunnel-setup created`. If your install has a different name, substitute it for `mcp-tunnel`.